Trying to name an Owner as a Claude Tag channel manager doesn't work. That Enterprise plan role gives non-Owners the ability to set up Claude in particular Slack channels, and an Owner can configure all channels without it. So when someone selects **Add managers** on a channel's page and looks for an Owner, that person can't be added and is shown as **Already has full access**.